An equity research associate tells her IT contact that she wants a copy of her past conversations with Claude in Office. She also mentions that some of the history does not seem to be showing up.

Her IT contact can address both points with one command from the claude-for-msft-365-install plugin, found in Anthropic's anthropics/financial-services repository:

```
/claude-for-msft-365-install:export-data
```

Run inside the session, it exports a copy of a user's chat history, skills and MCP registrations from the Claude Office add-in. The same command gives the exact on-disk paths and explains what to check when history looks missing. This matters because the data lives in browser storage on the associate's own machine. The export contains sign-in credentials and connector tokens too, so the output folder is treated as a secret.